The Compose file at a piano manufacturer still tells setup to register a new authority, but the developer has no setup token and has already generated `ca.crt` and `ca.key` so that Claude Enterprise can reach a tuning-records MCP server. This is the MCP tunnel's "Your own CA" option.

With an Owner, add the certificate authority (CA) to the tunnel. In `docker-compose.yaml`, replace the `--register-ca` line with:

```yaml
      - --ca-dir=/data/own-ca
```

From the deployment directory, copy the CA and run setup:

```bash
sudo install -d -m 0700 -o 65532 -g 65532 data/own-ca &&
  sudo install -m 0400 -o 65532 -g 65532 /path/to/ca.crt /path/to/ca.key data/own-ca/ &&
  docker compose run --rm -T setup
```

The log should end with `init completed successfully`. Then move the new `ca.key` from the directory where you created it to your secrets manager. Leave the copy in `data/own-ca`, which setup reads.